**Recipe 01: The Chief of Staff Agent**

"The Chief of Staff Agent" is recipe 01 among the Claude Agent SDK recipes in Anthropic's claude-cookbooks repository. The notebook builds an AI Chief of Staff for a startup CEO, and uses that project to showcase advanced SDK features for production environments. It demonstrates how to create agent architectures that include governance, compliance and specialized expertise. The companion code is in `chief_of_staff_agent/`.